How does a Python loop over a Claude Managed Agents (beta) event stream know when to stop? It breaks once the agent has finished, which the stream signals with a `session.status_idle` event. Until then, text from the agent is read from `block.text` for each block in `event.content` where `block.type == "text"`, on events of type `agent.message`. The name of a tool being used, such as `bash` or `write`, is found in `event.name` on events of type `agent.tool_use`.